Crossword constructors refine grids with an assistant that has thinking enabled on the Claude API. Its developer notices each request writing almost the entire conversation to the prompt cache, shown by a large `cache_creation_input_tokens` in `usage`, and is about to build a logger that compares request bodies.

Two checks come before that work: the model and the turn shape. With thinking enabled on a model that strips prior-turn thinking blocks, the invalidation happens server-side. Neither payload diffing nor cache diagnostics, the opt-in server-side comparison of requests on platforms that have it, can localize this cause. The developer should first establish whether the model in use strips those blocks. The turn-shape check asks whether a single turn appends more than 20 positions, the other case that shows nothing in either tool. Diffing payloads makes sense once both are ruled out.